**Naming questions and lifecycle questions go to different Claude Platform pages**

"How do aliases and pinned snapshots work?" and "What retirement commitment applies to Claude Opus 5.5?" can come up in the same conversation, yet the Claude Platform docs answer them in two places. Anything about lifecycle status or retirement is handled by "Model deprecations" (https://platform.claude.com/docs/en/about-claude/model-deprecations). Anything about the workings of a model ID, alias or pinned snapshot belongs to "Model IDs and versioning" (https://platform.claude.com/docs/en/about-claude/models/model-ids-and-versions).